A yoga studio's booking app has a "Join Meeting" button under its embedded Zoom class. Tomás, the freelancer who maintains it, needs the button hidden while a student is in the meeting and visible again after the meeting connection ends.

The React example in the Zoom plugin's Component View skill (`zoom-meeting-sdk-web-component-view`, partner-built, in anthropics/knowledge-work-plugins) keeps an `isJoined` state and renders the button only when it is false. Component View is the embeddable form of the Zoom Meeting SDK for Web, and its client emits a `connection-change` event whose payload has a `state` field. The example's handler sets the joined state to true when `payload.state === 'Connected'` and to false when `payload.state === 'Closed'`. The other two states, `'Connecting'` and `'Reconnecting'`, leave it unchanged.

```tsx
const handleConnectionChange = (payload: any) => {
  if (payload.state === 'Connected') {
    setIsJoined(true);
  } else if (payload.state === 'Closed') {
    setIsJoined(false);
  }
};

clientRef.current.on('connection-change', handleConnectionChange);
```